**Asking users for plugin settings at enable time**

A Claude Code plugin often needs something only the user knows, such as a team's API endpoint. Instead of telling people to open `settings.json` and add it by hand, the author can have Claude Code ask for it at the moment the plugin is enabled. Every value gets an identifier like `api_endpoint`: letters, digits and underscores are allowed, while a leading digit, as in `2fa_mode`, is not. These declarations go under the manifest's `userConfig` key in `plugin.json`.